Three hundred rooftop inverters report to a solar installer, whose agent on the Claude API pulls yesterday's output for each one and lists the underperformers. Claude requests a reading, gets it, and requests the next, so most of the run is spent on model calls that involve no thinking about the data.

Programmatic tool calling suits a run of tool calls that needs no reasoning in between. Claude writes one script that makes all the calls, and the model is not sampled again until that script finishes. The long chain of model round trips, each with its own wait for a first token, drops away.

The feature has a fixed overhead, which limits where it pays. Checking two or three inverters gains little. So does diagnosing a single fault, where Claude must read each result before deciding which call comes next.